Nadia's Python agent loads its shortcuts and project instructions correctly, yet the script meant to run after every file edit never fires. Her options contain `setting_sources=["project"]`, and the trigger is configured in `.claude/settings.local.json`.

The list is missing an entry. In the Claude Agent SDK, `setting_sources` selects which settings files load: `"project"` covers `.claude/settings.json`, while `.claude/settings.local.json` belongs to a separate source called `"local"`. Hooks, the scripts that run automatically before or after tool calls, load from that file only when the list includes `"local"`:

```python
from claude_agent_sdk import ClaudeAgentOptions

options = ClaudeAgentOptions(
    model="claude-opus-5-5",
    cwd="chief_of_staff_agent",
    allowed_tools=["Bash", "Write", "Edit", "MultiEdit"],
    setting_sources=["project", "local"],
)
```

Keeping `"project"` in the list preserves her shared settings, `CLAUDE.md` and slash commands, and adding `"local"` brings in the hook configuration.